**`text_editor_20250728`: declaring the text editor tool**

`text_editor_20250728` is the `type` value that provides the text editor tool in a Claude Messages API request. The entry in the `tools` list needs only that `type` and the `name` `str_replace_based_edit_tool`. The tool uses an Anthropic-defined schema and lets Claude view and modify text files. This example uses the Python SDK with `claude-opus-5-6`:

```python
client = anthropic.Anthropic()

response = client.messages.create(
    model="claude-opus-5-6",
    max_tokens=1024,
    tools=[{"type": "text_editor_20250728", "name": "str_replace_based_edit_tool"}],
    messages=[
        {
            "role": "user",
            "content": "There's a syntax error in my primes.py file. Can you help me fix it?",
        }
    ],
)
```